**Looking for a rank number to make one rule win**

"Where do I put the number that makes my rule go first?" asks a developer at an auction house who scripts Claude's web access rules.

The Claude Tag API, in beta for Claude Enterprise organizations only, can't set one. The rules are domain entries in Bundles. In an environment that Anthropic hosts, Agent Proxy checks Bundles by level: the Slack channel, its workspace, the Slack defaults, and then wider attachments such as the organization. It stops at the first level with a matching entry or credential.

Some entries do have their own priority, which changes their place in that order. Such an entry is read-only: `read_only` is `true`, the API doesn't show the priority, and an update or delete returns `400` with `domain_read_only`. The developer should allow for a read-only entry sitting elsewhere in the order than its level suggests.